**After prepping an old key for Claude with `set-attributes`, my `owner` tag vanished. Did I break something?**

That's how the command behaves. When you tag an existing Azure Key Vault key for Claude's customer-managed encryption keys (CMEK), `--tags` replaces the current version's tags instead of adding to them. List every tag you want to keep as `name=value` next to the organization tag. Rerunning with your old tag included puts it back:

```bash
az keyvault key set-attributes \
  --vault-name <your-vault-name> \
  --name <your-key-name> \
  --ops wrapKey unwrapKey \
  --tags anthropic-org-<ORGANIZATION_UUID>=true owner=infra
```

Here `owner=infra` stands for your original value, and `<ORGANIZATION_UUID>` is your Anthropic organization ID in lowercase. There's a second side effect to know about. `--ops wrapKey unwrapKey` limits the key to those two operations.